Omega Point is a company with a connector listed on the Claude marketplace, where it calls itself "the AI-native investment intelligence platform for hedge funds, asset managers, and allocators." The listing opens with a one-line summary of the offering: "Turn market, index, and portfolio data into decisions: institutional risk, performance, and factor analytics in one place." Both descriptions are the company's own wording about its platform.